After a move from 0.18.0 to 0.20.0, the server behind a furniture retailer's product-description agents won't come up. Nothing in the configuration changed, including a handful of extra header names written with underscores years ago, among them `x_api_key`.

Self-hosted Claude Managed Agents 0.20.0 treats `inference.headers`, the setting for custom headers, differently from 0.18.0. An underscore in a name is read as a hyphen, and the server refuses to start if a name is reserved or appears twice.

Two cleanups follow. First, `x_api_key` turns into the reserved `x-api-key`, so it must be deleted. Second, names such as `team_id` and `team-id`, which differ only by `_` and `-`, now count as a repeat, so only one of them should be kept. Ideally both edits go into the new release's files before the upgrade.